Finding vulnerabilities, verifying them and then drafting patches for the user to apply was the subject of an Anthropic changelog entry published on Jul 22, 2026. Its title was "Vulnerability scanning in Claude Code," and it was marked as a beta. The entry announced that Claude Code could now do this work through a plugin, and the product running as that plugin was Claude Security.